**Q: I switched off "Share resources with this group" in Claude Enterprise, yet the group can still open its old projects. What did I miss?**

That setting only stops new shares; projects shared earlier stay shared. To revoke them, open the group's edit form, go to Visibility settings, select "Remove this group's access to all [number] projects," and save the group. The reverse also holds: removal clears existing shares but doesn't prevent future ones, so you need both actions for both effects. Since you've already turned sharing off, the removal completes the job. It runs in the background, and a group with more than 1000 shared projects may take several minutes or longer.